The `content` array of a `role: "system"` message is where `tool_addition` and `tool_removal` blocks are placed in a Claude Messages API request using the mid-conversation tool changes beta. The blocks may stand alone or share the array with `text` blocks. Their effect starts at that point in the conversation and continues onward. Two limits govern position: the message has to satisfy the usual placement rules for mid-conversation system messages, and it can't directly follow a paused turn.